Claude Managed Agents, Anthropic's API suite for cloud-hosted agents, has its inspection tools built directly into the Claude Console. Three are provided there: session tracing, integration analytics and troubleshooting guidance. According to Anthropic, they let developers inspect every tool call, every decision and every failure mode of an agent running on Managed Agents.